**Drawing the architecture on a whiteboard**

Jonas, a new engineering lead, has to explain to his team how their support agent will let the model write scripts against Model Context Protocol (MCP) servers. His first sketch shows the script talking straight to each server and the model reading every result.

MCP programmatic tool calling is arranged differently, with three components.

**The sandbox** runs model-generated code in isolation with no direct network access. Generated function stubs, which route calls back to the host, are its only interface to the outside.

**The host** acts as a broker. It receives a function call from the sandbox, maps it to the correct MCP server, executes the tool call, and returns the result to the sandbox.

**The model** sees only what the sandbox returns, typically `console.log` output or a final return value.

That last boundary gives the model and Jonas's developers precise control over what enters the context window.